Tidying up the startup code of a veterinary clinic's appointment assistant, a Java developer cuts the tracing setup down to a tracer provider and a global registration. He assumes that the piece which carries trace context between services comes switched on by default, so he deletes that line.

The line has to come back. That piece is called a propagator, and OpenTelemetry for Java registers none when it is built in code. A setup for tracing Claude calls through the Anthropic Java SDK therefore sets one explicitly on `OpenTelemetrySdk.builder()`, using the W3C trace context propagator:

```java
OpenTelemetrySdk.builder()
    .setTracerProvider(tracerProvider)
    .setPropagators(ContextPropagators.create(W3CTraceContextPropagator.getInstance()))
    .buildAndRegisterGlobal();

var client = AnthropicOkHttpClient.fromEnv();
```

In this code, `tracerProvider` is the `SdkTracerProvider` the application built earlier. The whole block runs before the first Claude call that should be traced.